An agent definition in Claude Managed Agents (beta) declares a custom tool's name and input shape, while the implementation lives in client code. For the TypeScript SDK's session tool runner (`client.beta.sessions.events.toolRunner`) to execute it, the client supplies the identical name, a description, a Zod object schema and an async function that returns the result. Zod is imported from the `zod/v4` path. The helper that bundles those pieces is `betaZodTool`:

```typescript
import { z } from "zod/v4";
import { betaZodTool } from "@anthropic-ai/sdk/helpers/beta/zod";

const testTool = betaZodTool({
  name: "run_tests", // same name as on the agent
  description: "Run the test suite",
  inputSchema: z.object({ test_path: z.string() }),
  run: async () => "All 42 tests passed.",
});
```